**Briefing: Rtl Chat Fixer**

Rtl Chat Fixer is a plugin listed in the Claude marketplace, at claude.com/marketplace/plugins/rtl-chat-fixer. Its subject is right-to-left text, abbreviated RTL, which is writing that runs from the right side of a line toward the left. Left-to-right text, such as English, is abbreviated LTR.

**The problem it addresses.** The plugin's listing says that it fixes jumbled RTL text in Cowork and Claude Desktop chat. Those two products are the ones that the listing names.

**How it works.** According to the listing, the fix comes from teaching Claude how to structure mixed-direction responses, meaning replies that contain both RTL and LTR text.

**Languages.** The plugin's description names Hebrew, Arabic, Persian and Urdu, and it extends the scope to "other RTL languages."

**Contents.** Under the heading "What's included," the listing shows one item, a skill named `rtl-chat`. The skill's description says that it ensures Claude's chat responses are properly formatted for RTL text in Hebrew, Arabic, Persian (Farsi), Urdu and other RTL languages. It singles out one case in particular, which is RTL text mixed with English or other LTR content.

**Names to keep apart.** The plugin is called Rtl Chat Fixer, and `rtl-chat` is the skill that comes inside it.